On Monday morning, a legal-research product's agents accept messages but never get a place to run their tools. The developer finds that Google Kubernetes Engine (GKE) upgraded the cluster to 1.37.2-gke.1325000 over the weekend. His first impulse is to run the migration that the team postponed.

He should stop there. Self-hosted Claude Managed Agents on GKE depends on the Agent Sandbox add-on, and GKE 1.37.2-gke.1325000 or later removes the add-on's `v1alpha1` API. Without the move to `v1beta1`, no sandbox starts.

For a cluster or sandbox chart install still showing `v1alpha1` at that version, the path is the cluster recovery procedure. Do not start with the move. Holding upgrades and then moving is the path for GKE versions before 1.37.2-gke.1325000, and this cluster has already passed that point.